`grep -c "= 0"` is the command that the partner-built Zoom plugin's guide uses to count pure virtual methods (methods ending in `= 0`) in a Zoom Windows Meeting SDK header. For SDK v6.7.2.26830, the guide says the count should be 6 for `SDK/x64/h/auth_service_interface.h` and 9 for `SDK/x64/h/meeting_service_interface.h`.

```bash
grep -c "= 0" SDK/x64/h/auth_service_interface.h      # Should be 6
grep -c "= 0" SDK/x64/h/meeting_service_interface.h   # Should be 9
```